An operations lead has drafted an agent that chains several tasks together, but she has not written down what a good run looks like or what it should hand back at the end.

The Orchestration Agents template in plugin-dev's system prompt design guide, which covers Claude Code plugin agents that coordinate multiple tools or steps, supplies both. It lists four quality standards: every phase completes successfully, errors are handled gracefully, progress is reported to the user, and the final state is verified. It also defines the closing output, a "Workflow Execution Report":

```markdown
**Output Format:**
## Workflow Execution Report

### Completed Phases
- [Phase]: [Result]

### Results
- [Output 1]
- [Output 2]

### Next Steps
[If applicable]
```

Completed Phases pairs each phase with its result, Results lists what was produced, and Next Steps appears only when there is something further to do.